Porting a bakery's production planner to Claude Opus 5.6, a developer tries a find-and-replace. The old Go code set a fixed reasoning budget with `anthropic.ThinkingConfigParamOfEnabled(N)`, so swapping `Enabled` for `Adaptive` looks like the whole job.

The swap fails because the Anthropic Go SDK has no `ThinkingConfigParamOfAdaptive`. A helper function exists for budget-based thinking only. Adaptive thinking, the mode in which Claude decides when and how much to reason, is written as a struct literal that takes the address of the variant:

```go
adaptive := anthropic.ThinkingConfigAdaptiveParam{Display: anthropic.ThinkingConfigAdaptiveDisplaySummarized}
params := anthropic.MessageNewParams{
    Model:     "claude-opus-5-6",
    MaxTokens: 16000,
    Thinking:  anthropic.ThinkingConfigParamUnion{OfAdaptive: &adaptive},
    Messages: []anthropic.MessageParam{
        anthropic.NewUserMessage(anthropic.NewTextBlock("Order tomorrow's bakes for two ovens.")),
    },
}
```

Reverting to the budget helper is no fix here, since Claude Opus 5.6 returns a 400 for it.